Several turns ago, a developer working on a chess-training site asked Claude Code to look at a pasted snippet that her company's policy server refuses. Now each new prompt is rejected, and her habit is to quit and rebuild the session by hand.

The rejections come from Inference hooks, which let a Claude Enterprise organization's AI security server allow or deny governed requests. Since each request includes the whole conversation, a server that evaluates the whole transcript keeps seeing the snippet. Claude Code can roll the conversation back:

```
/rewind
```

She selects the prompt that first brought the content in, which may be earlier than the latest denied one. If Claude Code asks, she selects **Restore conversation**. That prompt returns to the input field, where she edits or clears it before continuing. Running `/clear` starts over entirely.